An operations lead has several quote rounds running at once and keeps other material on the same working page. He worries that updating one round will overwrite another round or disturb the saved files.

The supplier-quote-request skill in the Claude for Manufacturing plugin handles this by giving each sourcing event its own `###` heading inside the `## Sourcing events` block of the Open work page, where the skill keeps tracking state between runs. An update replaces that one entry in place:

```
put --block "Sourcing events" --entry <event id>
```

The event id names the entry to replace, for example `SRC-2026-10-14-PN-4471-B-BO`. Every other block and file on the page stays as it was, so the update for one event does not rewrite the rest of his working record.